The `messages` array in a Claude Messages API request has a rule for its opening entry: the first message must have the role `user`. An `assistant` turn can appear later in the history, but it cannot occupy position zero. In the TypeScript SDK, a valid history begins like this:

```typescript
const messages: Anthropic.MessageParam[] = [
  { role: "user", content: "My name is Alice." }, // first entry
  { role: "assistant", content: "Hello Alice! Nice to meet you." },
  { role: "user", content: "What's my name?" },
];
```